A developer whose ticket classifier needs higher accuracy can follow a worked example that moves from 70% to 95%+ on a 10-category insurance support task. The gain comes in stages, by layering prompt engineering, retrieval-augmented generation (adding similar labeled examples to the prompt, abbreviated RAG), and chain-of-thought reasoning. That example is Garvan Doyle's Claude Cookbook guide "Classification with Claude", dated May 19, 2024, whose Python code calls `claude-haiku-5-5`. The accuracy figures refer to the guide's own insurance ticket dataset, which was synthetically generated.